**Q: Just getting started with Claude from PHP. I expected the client constructor to take `timeout:` and `maxRetries:` as arguments, but neither exists. How am I meant to configure them?**

`Anthropic\Client` in the Claude API PHP SDK has neither argument. Both settings are options inside `requestOptions:`, an array that `new Client()` accepts for the whole client and that `create()` and the other methods accept for a single request.

```php
use Anthropic\Client;
use GuzzleHttp\Client as GuzzleClient;

$client = new Client(requestOptions: [
    'transporter' => new GuzzleClient(['timeout' => 5.0]),  // seconds
    'maxRetries' => 2,  // the default
]);
```

Notice where the timeout sits. The SDK doesn't enforce its own `'timeout'` option, so that option alone has no effect, and a real limit is set on the HTTP client passed as `'transporter'`.